An existing Claude Enterprise organization that never saved a choice about letting Claude search the web was given a date: January 15, 2027. On that day, according to Anthropic's changelog announcement of December 16, 2026, the capability would switch on by default for such organizations. The announcement excluded those with HIPAA or CMEK and those on K-12 programs. The capability in question is called web search.